**Q: I'm just starting out in privacy work. What does the claude-for-legal dpa-review skill look for on roles, scope and subprocessors?**

In Anthropic's privacy-legal plugin, the dpa-review skill sets a test and names a common fight for each of these terms of a Data Processing Agreement (DPA). On roles, it wants a clear controller/processor designation that matches reality; the fight comes when a counterparty applies a label such as "joint controller" that doesn't fit the relationship. Processing scope should be limited to documented instructions and defined purposes, and the thing to watch for is an open-ended expander like "and related purposes." For subprocessors, the DPA should disclose a current list and define a change mechanism, where the dispute is blanket approval vs. veto vs. notice-only.